`access_denied` can reach a Linked billing app (Claude Platform OAuth, in beta) that isn't live yet when an unlisted person attempts to link an organization. At that stage, only people on the app's **Test users** list are accepted. The approval page refuses everyone else, and the app receives `access_denied` if the refused person goes back to it. Checking whether that person is on the list is a sensible first step.